**A reference that says "pages 1–2" for one sentence**

A librarian's volunteer coder added page references to a reading-room assistant. A patron complained that a one-line fact was labeled "pages 1–2", yet page 2 had nothing about it.

The label came from printing both page fields of a Claude API citation as they arrive. For PDFs, citations have the type `page_location`, with page numbers that start at 1. In the Claude Cookbook's Citations example, text found on page 1 alone is cited with `start_page_number` 1 and `end_page_number` 2. The end value therefore points one past the last cited page. To show readers the real range in Python, subtract 1 from it:

```python
first = citation.start_page_number
last = citation.end_page_number - 1
label = f"page {first}" if first == last else f"pages {first}-{last}"
```

With the values 1 and 2, the label reads "page 1".